`advisor_tool_result` blocks hold what the advisor model returned to the executor model in the Claude API's advisor tool (beta). In a multi-turn conversation, send the full assistant content back in later requests with these blocks left verbatim. The procedure is the same whichever advisor model is configured. When the block's `content` is the encrypted `advisor_redacted_result` variant, as it is with `claude-opus-5-6` as the advisor, the server decrypts it in the next request and renders the advice into the executor's prompt.